Helena is preparing paperwork for a Model Context Protocol (MCP) community group and cannot tell which things she must write herself and which are already settled for every group. Her draft mixes both.

SEP-2149 (a Specification Enhancement Proposal created 2025-01-15, status Final) separates them into two parts. Part one, Group Governance, holds the rules that apply to all MCP Working Groups and Interest Groups, with lighter expectations for Interest Groups where appropriate. Part two, the Charter Template, is the structure each group fills in to document its own mission, scope, leadership and operations. Helena should treat the governance part as given and put her effort into the template, writing down what is specific to her group. A Final SEP preserves the design as accepted, so she should consult the current MCP specification and changelog for authoritative requirements.